The monthly harvest summary for a community-garden network used to be saved and left for someone to collect. Now the coordinator wants the agent to email it to plot holders too, and the developer wonders whether touching an outside system means dropping the rubric and opening with a plain request.

It does not. In a Claude Managed Agents scheduled deployment (beta, header `managed-agents-2026-04-01`), which creates a session at each cron firing, a run that produces a report, a dataset or a PR keeps its outcome even if it then emails or posts the result. The summary still exists as an artifact for the grader to score, so `initial_events` continues to begin with `user.define_outcome` and its starter rubric.

The `user.message` opening is for conversational runs, runs with no checkable output, and runs whose work is changing outside records, such as filing or closing tickets.